Marguerite looks after a shared configuration for her team's workstations. She wants Claude Code to stop retrieving feature toggles, but some machines run a current version while the build servers remain on v2.1.300.

Two environment variables turn off feature-flag fetching. The older one, `DISABLE_GROWTHBOOK`, requires Claude Code v2.1.124 or later and still works. It has been superseded by `CLAUDE_CODE_DISABLE_FEATURE_FLAGS`, which requires v2.1.319 or later. The newer name is the one to use unless a machine on v2.1.318 or earlier reads the configuration.

Her build servers fall into that exception, so she keeps the older name in the shared `settings.json`:

```json
{
  "env": {
    "DISABLE_GROWTHBOOK": "1"
  }
}
```

Once every machine reaches v2.1.319, she can switch to `CLAUDE_CODE_DISABLE_FEATURE_FLAGS`.